**Renaming groups that come from our identity provider**

Our Claude Enterprise org gets some of its groups from our identity provider. I figured I could tidy up their names with the Claude API like any other group. Will that work?

**Answer:** It won't. An RBAC Group provisioned by an identity provider has the source type `"scim"`, and the Claude API doesn't allow such groups to be modified. The Update RBAC Group endpoint (`POST /v1/organizations/rbac_groups/{rbac_group_id}`), which changes a group's name, therefore can't rename them. If your cleanup script goes through many groups, leave out every group whose source type is `"scim"`.